**Q: Total beginner with agent teams in Claude Code here. What's a sensible first thing to try? I was thinking of having a team build a feature.**

Begin with something that has clear boundaries and doesn't require writing code. Reviewing a pull request (PR), researching a library, and investigating a bug are all good first tasks. They show the value of parallel exploration, and they avoid the coordination challenges that come with parallel implementation, such as building a feature with several teammates at once.

In an agent team, a lead session coordinates other Claude Code instances called teammates, each working in its own context window. The feature is experimental and disabled by default, so set `CLAUDE_CODE_EXPERIMENTAL_AGENT_TEAMS=1` in your `settings.json` or environment first.